On December 1, 2026, Claude Team organizations get one setting switched on by default, except where an admin picked "Keep disabled" for it. That setting is Chat and Cowork unified, located in Organization settings > Capabilities. It matters because Team and Enterprise organizations need it, together with Claude Code cloud sessions, before they can use the public beta of the new version of Claude projects.